**People keep mentioning "Agent Proxy" in our Claude Tag rollout. What is it, and how does it treat a request?**

Agent Proxy is Claude Tag's network layer. Say Claude runs `curl` against `status.example.com` in your support channel. The request passes through Agent Proxy, where a matching allow domain entry lets it through and a matching block entry refuses it.

With no matching entry or credential, Agent Proxy follows the network access setting of the channel's environment, the sandbox that Claude works in. One exception applies: if an entry names that host and allows only some methods (the default) or paths, Agent Proxy refuses unmatched requests to the host. A default allow entry for `status.example.com` therefore causes a `POST` that nothing else matches to be refused. Entries are managed through the Claude Tag API, a beta for Claude Enterprise organizations.